**Q: I figured I could get around the reserved-name error by declaring our `constructor` marketplace in a Claude Code settings file instead of running the add command. Will that work?**

No. When a settings file declares a marketplace under `extraKnownMarketplaces`, Claude Code attempts to add it at startup, and that attempt fails the same way. Reserved names are the member names every JavaScript object has, such as `constructor`, `toString` or `valueOf`.

The message, `Cannot add marketplace "<name>": Claude Code reserves this name and cannot register a marketplace under it`, appears on the **Errors** tab in `/plugin`, the panel's list of load failures. To fix it, change `name` in the marketplace's `marketplace.json`, or ask its owner to do so, and then add the marketplace again.